**Q: My Setup export has both `allowedEgressHosts` and `coworkEgressAllowedHosts`. Looks like a duplicate. Can I just edit the new one?**

Edit both, and keep their values the same. Claude Desktop v19.56994.1 (December 22, 2026) changed the Setup window's macOS and Windows exports, and the policy templates, for third-party deployments. A setting that has a newer name appears under both names. In your example, `allowedEgressHosts` is the new name and `coworkEgressAllowedHosts` is the old one.

The duplication serves older installs: versions of Claude Desktop before 19.28495.0 read only the old name. If you changed only `allowedEgressHosts`, those versions would not see your edit.